**Claude Haiku 5.5 and late results**

Claude Haiku 5.5 more often disregards a late result when the user's text shares its message. A late result is the output of an async tool call on the Claude API, sent after the call was first answered as `running`. On this model, if the user writes while the application is waiting after Claude ended its turn and a result is ready, the result gets its own request. The user's text is sent once Claude has responded to it.